**I want to keep certain evenings free of Claude. Can I mark off particular days and times?**

Quiet hours do this by adding light friction during windows you set aside for something else. The feature is in beta on Free, Pro, Max, and Ultra plans. In Claude on the web or Claude Desktop:

1. Open Settings > Wellbeing (Settings > Time and focus in the older Settings layout).
2. Under Quiet hours, click the days of the week when quiet hours should apply.
3. Choose the start and end times for those days.

The schedule then applies across the web, Claude Desktop, and Claude Mobile. Quiet hours do not lock you out, and you can always continue if you open Claude during them.